**Q: My agent uses an MCP server, and its deployment run failed with `mcp_egress_blocked_error`. Is the MCP server down?**

This error points at network policy, not at the server's health. On a Managed Agents deployment run (Claude API, beta), `mcp_egress_blocked_error` means that an MCP server host used by the deployment's agent is blocked by the environment's network policy. The failure happens at session creation, so the run's `session_id` is null and `error` holds this `type` with a human-readable `message`.

Compare the MCP server hosts that the agent uses against the network policy of the deployment's environment. The run's `agent` field, returned by `GET /v1/deployment_runs`, gives the agent `id` and `version` that fired.